**`url_not_in_prior_context`: sources that trigger it**

`url_not_in_prior_context` is what the agent receives from `web_fetch` in Claude Managed Agents when the requested URL has no qualifying earlier appearance in the session. Under the rule introduced on October 7, 2026, these locations did not qualify on their own:

- Claude's own output
- the agent's system prompt
- an attached document
- output from a tool such as `bash`, `read`, or an MCP tool

The error is delivered as a result of the `web_fetch` call, so the agent is the one that sees it. Sending the URL in the text of a `user.message` event makes it fetchable.